A principal investigator must justify a method choice to her group. Their cells were processed separately from the annotated atlas they want to borrow labels from, and she worries that technical differences between the two datasets will spoil the result.

The scvi-tools skill in the bio-research plugin of Anthropic's knowledge-work-plugins repository addresses this in `label_transfer.md`. The task is reference mapping: predicting cell types in unannotated query data with a model trained on an annotated reference. According to that file, the scANVI model excels at it for three reasons. It jointly embeds reference and query in a shared space. It transfers labels probabilistically, so predictions come with probabilities. It also handles batch effects between reference and query, which is the concern she raised about the separately processed datasets.